**invoice-chase: confirming Airwallex tool names**

The invoice-chase skill in Anthropic's small-business plugin follows Airwallex's own guidance to take tool names from the connected server's tool list rather than assume them. On first use, the skill tells Claude to confirm that three tools exist by name:

```
list_billing_invoices
retrieve_billing_customer
create_payment_link
```

If the production server names them differently, Claude is to adapt.